An already linked Google Cloud project can be kept out of zero data retention (ZDR) on Claude Models on Google Cloud (Google managed), as an alternative to creating a new project for requests that shouldn't get ZDR. Before you accept the Platform Zero Data Retention terms, ask your Anthropic account team to keep ZDR off that project. The whole project then has to meet the 30-day data retention requirement of the models it uses. Wait for the team's confirmation before you accept the terms.